Local session transcripts in the Compliance API cover sessions on users' machines. Anthropic retains them for 6 years by default. In organizations with HIPAA readiness enabled, the period is 30 days. An organization that sets a finite custom conversation retention period gets that period in place of the default, even when it's shorter than 6 years. Lengthening the period later doesn't restore transcripts that have expired, so export each transcript you must keep past the period before it expires.